**Q: I like working in several terminal tabs. Any problem spreading the `docker compose` commands of a self-hosted Claude Managed Agents restore across them?**

Stick to one prepared terminal for every `docker compose` command in the restore. Part of preparing it is clearing three variables:

```bash
unset ANTHROPIC_BASE_URL ANTHROPIC_API_KEY ANTHROPIC_AUTH_TOKEN
```

If any of them still has a value, Docker Compose passes it to your self-hosted Claude Managed Agents server, and the server uses it for model calls. A second tab where you haven't run the `unset` could still carry those values, so a Compose command issued there could hand them to the server.